**Q: I've got `rows` back from `client.beta.organization.analytics.cost.list(...)` in Python, grouped by project and `cost_code`. How do I pull the tag value out safely when some rows don't have one?**

Fall back to an empty dict at each level. For a Usage and Cost Analytics API cost report grouped by claude.ai project and project tag (beta, Claude Enterprise), this loop prints the project ID, the code and the cost:

```python
for row in rows:
    tags = row.group.tags or {}
    cost_code = tags.get("claude_project", {}).get("cost_code")
    print(f"{row.group.claude_project_id}, {cost_code}: {row.cost.amount}")
```

The tag value sits two levels down, under `claude_project` and then under your tag key, so replace `cost_code` with your own key. `row.cost.amount` is a decimal string in cents.